**`context-management-2025-06-27`**

`context-management-2025-06-27` is the beta name that enables context editing on the Claude API. In the Python SDK it goes in the `betas` list of a call made through the `client.beta` namespace, and the SDK then sends the `anthropic-beta` header. This example uses the model `claude-opus-5-6`:

```python
client = Anthropic()

response = client.beta.messages.create(
    model="claude-opus-5-6",
    max_tokens=1024,
    messages=[{"role": "user", "content": "Hello, Claude"}],
    betas=["context-management-2025-06-27"],
)

print(response.content)
```